Three tenant messages make up a tiny test of a Claude maintenance-reply drafter, and the property manager's developer wants one number for how much the new prompt improved replies. The third message was run only on the old prompt.

In the hillclimb state schema (v2), that number is the `mean` of a `PairedDelta`, which compares a variant with a reference case by case. Each case's delta is the variant's mean across its repeated runs (reps) minus the reference's mean across its reps.

- Leaky tap: the variant scores 8 and 6 (mean 7), the reference 5 and 5 (mean 5), so the delta is 2.
- Broken lock: both means are 6, so the delta is 0.
- Noisy boiler: it is missing from the variant and does not count.

The average of the deltas gives `mean: 1`, and `n` is 2, the number of cases present in both variants.